**Ordering a backlog of Claude prompt edits by expected payoff**

A team with an eval and a goal of lower cost usually has more prompt-edit ideas than eval rounds. This ranking, based on representative benchmark measurements of Claude-powered apps, puts the largest effects first.

| Rank | Edit | Measured basis |
|---|---|---|
| 1 | Test removing "verify twice" | The phrase added 48% per case, from duplicate lookups and re-deliberation |
| 2 | Test removing "be maximally thorough" | The phrase added 39% per case, from unneeded tool calls |
| 3 | Look for other wording that causes redundant actions | Same mechanism as ranks 1 and 2 |
| 4 | Trim words | Comes after the audit for redundant actions |

The first two rows lead because of their combined weight. Those two action-triggering instructions, meaning wording that makes the model do additional work, cost about double what all the other measured cost-adding patterns cost together. Redundant actions are therefore audited before any word-trimming begins.

**When the order shifts.** A latency-bound product promotes one more item: prompting for fewer output tokens. Output length governs waiting time in addition to cost, and tokens that stream to a user are felt directly as latency. A team shipping such a product moves that edit up its list.

**Limits of the table.** The percentages describe what to anticipate and belong to no specific model version. Each edit still has to be measured on the team's own eval, for quality as well as cost.